A broken settings file keeps Claude Code's Remote Control server from starting at all. If `./rc-settings.json` contains invalid or malformed JSON, for instance, Claude Code prints `Error: Remote Control did not start, because sessions would skip part or all of the --settings file ./rc-settings.json: Invalid or malformed JSON`. The text after the path states what is wrong. Repair that problem in the file and rerun the command. The file in question is the one given to the `--settings` option:

```text
claude remote-control --settings ./rc-settings.json
```